# Glossary for connect token replacement on Claude Enterprise MCP tunnels

**Research preview tunnel.** An MCP tunnel whose page in claude.ai displays a **Beta** badge, displays **Beta token**, or has no **Connect tokens** section. Read the guidance on upgrading from research preview before replacing a token on such a tunnel.

**Install name.** The name of one install of the tunnel stack. The replacement commands use `mcp-tunnel`, along with `values.yaml` for Helm values, unless a step says otherwise. If your install is named `tunnel-lab`, for example, write `tunnel-lab` wherever a step or command has `mcp-tunnel`, and do the same on linked pages.

**`tunnel.connectTokenSecret`.** The Helm value naming the Secret that holds the connect token. When you create that Secret yourself, you replace the token by making a new Secret and setting its name here.

**`tunnel.tokenVersion`.** The Helm value to change when a secrets tool writes the token. The Secret stays the same. After confirming that it contains the new token, set any new value here and apply the change to restart the pods.

**`TUNNEL_TOKEN`.** The environment variable through which gateway pods on Helm get the connect token. This command lists the Secret that each pod reads for it, and a switch to a new Secret continues only if the new name appears alone:

```bash
kubectl -n mcp-tunnel get pods -l app.kubernetes.io/instance=mcp-tunnel,app.kubernetes.io/component=gateway \
  -o jsonpath='{..env[?(@.name=="TUNNEL_TOKEN")].valueFrom.secretKeyRef.name}'
```

**`relay authenticated`.** The log line from the second tunnel client on Docker Compose showing that it authenticated with the new token. The switch command removes the old client only when it finds this line. If the command prints nothing, run it once more. If it prints nothing again or prints `at capacity`, remove the second tunnel client.